Once an agent and an environment exist in Claude Managed Agents, putting them to work from C# means pairing their two IDs in a session. The definitions are not sent again, since the IDs identify them. Async tools are switched on in the same request.

```csharp
var session = await client.Beta.Sessions.Create(new()
{
    Agent = agent.ID,
    EnvironmentID = environment.ID,
    AsyncTools = new BetaManagedAgentsSessionAsyncToolsEnabledParams(),
});
```

The object that enables async tools is `BetaManagedAgentsSessionAsyncToolsEnabledParams`, and the beta method is `client.Beta.Sessions.Create`.